At most twenty versions come back when an Anthropic-approved platform lists the versions of an eligibility list through the Claude API without asking for a different amount. The ceiling can drop to a single version or rise as high as 1000 in one response. On `GET /v1/user_profiles/eligibility_lists`, the beta List Eligibility Lists endpoint, that maximum is controlled by the optional `limit` query parameter.